**Plugin sync in Claude Code terminal sessions**

Terminal sync keeps Claude Code's set of `<name>@synced` plugins in line with your claude.ai account. It runs once in the background each time you start Claude Code in a terminal where you sign in with that account. The sync downloads new and updated plugins, and it removes plugins that you or your organization turned off. Syncing in terminal sessions requires Claude Code v2.1.273 or later.